An operations analyst at a travel agency spends hours opening supplier websites, copying details and completing booking forms. The developer supporting him wants a full example of an AI doing that kind of web work.

In Claude Quickstarts (GitHub repository anthropics/claude-quickstarts), the Browser Use Demo is a complete reference implementation for browser automation powered by Claude. It shows how to let Claude navigate websites, inspect DOM elements (the parts that make up a web page) and interact with them, extract content, and fill forms. These abilities come through a custom browser tool backed by Playwright. The developer can use the project with a Claude API key and customize it for the agency's tasks.